**Abstract descriptions don't help me much. What does an actual incident look like when Claude Tag is on call at Anthropic?**

Sachin Malhotra of Anthropic's Continuous Integration team recounted one in his August 18, 2026 article. While he was on call, a colleague messaged him on Slack at 10pm: roughly 44 tests on a new service weren't firing. He pulled in @Claude, the team's Claude Tag agent, and asked what it saw. Claude found that the tests had disappeared when a feature flag was turned on that morning, and that reverting the flag would be safe. Malhotra asked his colleague to revert it. Three minutes later, Claude pinged him on Slack to verify that the skip rules had been removed and the error rate was back to baseline.